Sven's team has an agreed way they like Claude Code to present its answers, and he wants their onboarding bot to use it too. He put the style's name directly beside `model` and `cwd` in his configuration object, which turns out to be the wrong place.

In the TypeScript Agent SDK, `outputStyle` is not a field of the `Options` object that `query()` takes. It is a setting. To activate an output style, Sven sets `outputStyle` inside the inline `settings` object or in a settings file.

```typescript
import { query } from "@anthropic-ai/claude-agent-sdk";

for await (const message of query({
  prompt: "Walk me through this repository",
  options: { settings: { outputStyle: styleName } },
})) {
  console.log(message);
}
```

Here `styleName` is a string with the name of his team's style. The `settings` option accepts an inline settings object, a settings file path, or an inline JSON string.